Puzzled by her own logs, an operations engineer at a bike-sharing company notices that one administrator key shows up under two different labels. She uses it both to invite new colleagues and to pull the company's Claude event history.

The Compliance API Activity Feed labels the performer by what the request did:

| `actor.type` | Situation | Fields |
| --- | --- | --- |
| `api_actor` | A customer-issued API key called the Claude API or the Compliance API | `api_key_id`, `ip_address`, `user_agent` |
| `admin_api_key_actor` | An organization admin used an Admin API key to manage users, invites, workspaces, or API keys | `admin_api_key_id`, `ip_address`, `user_agent` |

Her invitations fall in the second row. Her history pulls fall in the first, because calls to the Compliance API produce `api_actor` whether they use a Compliance Access Key or an Admin API key. A parser needs to read the key identifier from a different field name in each case.